A developer designing an agent on Claude Managed Agents can settle its tools, skills, model, system prompt and sandbox without yet gathering a credential. If the design includes a Linear MCP server, for example, the Linear API token is needed at kickoff and not while drafting. The reason is that credentials bind when a session (a single run) is set up, which happens in `sessions.create()`.